Customers of a kitchen-remodeling planner chat for dozens of turns about cabinets and tile. Worried that the Claude API will charge extra to store the whole conversation again on every turn, the developer is about to cut long chats short.

That worry misreads how prompt caching bills. Writing to cache carries a premium of about 1.25×, but writes bill only the delta past the highest cache hit, meaning the tokens beyond the furthest point successfully read from cache. In a steady multi-turn loop, each request should read everything accumulated so far and write only what the last turn added.

The response `usage` object confirms it. On turn thirty, `cache_read_input_tokens` should cover the earlier conversation, while `cache_creation_input_tokens` should be small. Writes near the full conversation size on every request signal a fault to investigate.